An operations manager set up several connectors for her whole organization in the claude.ai admin console, and developers used them daily from Claude Code. The week IT deployed a fixed list of approved tool servers, those connectors vanished from everyone's terminal sessions.

The cause is `managed-mcp.json`, the file that gives administrators exclusive control over Claude Code's MCP servers. By default, deploying it suppresses the claude.ai connectors that Claude Code fetches itself, and that includes the ones an administrator configured for the organization in the admin console.

Copying each connector into the file isn't necessary. IT can add one key to a managed settings source, such as server-managed settings or a system `managed-settings.json` file:

```json
{
  "allowAllClaudeAiMcps": true
}
```

Claude Code then loads those connectors alongside the servers defined in `managed-mcp.json`.